**How do I see which workspaces are attached to a telemetry destination from Rust?**

Use the beta workspaces sub-resource of the Anthropic Rust SDK: `client.beta().organization().telemetry_destinations().workspaces()`. Its `list(WorkspaceListParams)` method sends `GET /v1/organizations/telemetry_destinations/{destination_id}/workspaces`, and awaiting the call gives you a `Page<BetaTelemetryDestinationWorkspace>`.

Listing is one of three methods on this sub-resource. The other two are `add` and `remove`, which change which workspaces belong to the destination. Methods for the destination record itself, such as `create` and `update`, sit one level up on `client.beta().organization().telemetry_destinations()`.